Someone reviewing a Claude Cowork draft, like a cost-anomaly report, usually wants it to follow a familiar format and to show which parts need checking first. For format and tone, place a sample you like in the folder Claude is working from, since Claude follows its structure and voice. For review priorities, extend the prompt with the words "flag anything you're not confident about."